**Last time I used Claude in Slack, everyone had to link their own claude.ai account, and every request started fresh. Should I tell new teammates to link theirs?**

You're remembering the earlier Claude in Slack, now labeled Legacy and retired. Claude Tag is the second generation of the Claude app in Slack, and it changes both points. In the Legacy version, each user linked their own claude.ai account. Claude Tag instead has one agent identity, the set of service accounts Claude acts with, which uses org-level service credentials. Legacy sessions were spawned per request, whereas Claude Tag keeps one persistent session per thread, and that session is shared. One-to-one DMs with Claude Tag use your own account.